A ski-resort guide app answers questions about new lifts and trail changes from the model's own knowledge. Its developer wants to print an honest "information most dependable through" date under each answer and to know which model pushes that date latest.

The figure to print is the reliable knowledge cutoff, the date through which a Claude model's knowledge is most extensive and reliable. For Claude Fable 5.1, which the app uses now, it is June 2026, and that model's training data cutoff is June 2026 as well.

Moving to Claude Fable 5.2 or Claude Haiku 5.5 would not change the label, since both also have a June 2026 reliable knowledge cutoff. Claude Opus 5.6 and Claude Sonnet 5.6 reach October 2026, four months further. A lift announced in September 2026 falls after Claude Fable 5.1's cutoff and before theirs.